**Decision guide: operating the commercial-legal plugin**

Each situation below is answered from the practice profile, the team document written by the cold-start interview of the commercial-legal plugin in Anthropic's claude-for-legal repository.

**An integration is unavailable.** The profile gives a fallback for each of four:

- No contract lifecycle management system (CLM), such as Ironclad or Agiloft: keep records manually, and the renewal-tracker skill runs against a local register.
- No e-signature service, such as DocuSign: route for signature yourself, outside the plugin.
- No document storage (Drive, SharePoint, Box): upload agreements directly for each review.
- No Slack: alerts and stakeholder summaries arrive inline rather than being posted.

**Integration status looks out of date.** Re-check it without a new interview:

```
/commercial-legal:cold-start-interview --check-integrations
```

Choose `--redo` when the interview itself needs repeating, and `--side sales` or `--side purchasing` when one playbook side was never configured.

**A document is leaving the legal team.** Remove the work-product header from counterparty-facing redlines and from stakeholder summaries forwarded outside legal. That header is prepended to every analysis, memo, review or assessment. For lawyers it reads "PRIVILEGED & CONFIDENTIAL — ATTORNEY WORK PRODUCT — PREPARED AT THE DIRECTION OF COUNSEL". For non-lawyers it reads "RESEARCH NOTES — NOT LEGAL ADVICE — REVIEW WITH A LICENSED ATTORNEY, SOLICITOR, BARRISTER, OR OTHER AUTHORISED LEGAL PROFESSIONAL IN YOUR JURISDICTION BEFORE ACTING". Confirm that the marking is right for your jurisdiction and matter.

**The playbook monitor needs tuning.** The template sets `pattern_threshold: 5` and `lookback_months: 12`. High deal volume and a wish for fewer, more confident proposals call for a higher threshold. A wish for earlier signals calls for a lower one.